`CLAUDE.md` memory files in the Claude Agent SDK come in two tiers with different default locations. The user-tier file is `~/.claude/CLAUDE.md`, or `CLAUDE.md` under `CLAUDE_CONFIG_DIR` if that variable is set. The project-tier file lives in the session's working directory, which is also where the session's working-directory artifacts are kept.